Sam, a marketing coordinator, connected several work apps to Claude months ago and leaves them all on, even when he's only brainstorming slogans. Claude sometimes searches the web during these chats too, although nothing in the task depends on recent news. Both habits have a cost, because tools and connectors (the apps linked to Claude) are token-intensive. Managing them frees up the context window, the amount of information Claude can work with in a single chat, and also helps usage limits last. Sam has two steps to take. He should turn off the connected apps that a given conversation doesn't need, and he should ask Claude not to search the web when current information isn't required, for instance by saying so at the start of the slogan chat.